`response.headers`, on the object returned by `client.messages.with_raw_response.create` in Anthropic's Python SDK, exposes the headers of a Claude Messages API response, including the workspace ID. Set `ANTHROPIC_API_KEY` to a key scoped to a single workspace, not to an Admin API key.

```python
import anthropic

client = anthropic.Anthropic()

response = client.messages.with_raw_response.create(
    model="claude-opus-5-6",
    max_tokens=1024,
    messages=[{"role": "user", "content": "Hello, Claude"}],
)
workspace_id = response.headers.get("anthropic-workspace-id")
print(f"Workspace ID: {workspace_id}")
```

The printed value looks like `wrkspc_01JwQvzr7rXLA5AGx3HKfFUJ`.